A tester on a screenwriting app tries to verify the new "studio pays" setting cheaply. She sends the same script to the prompt size check twice, once flagged for the studio's account and once flagged for the app's own, expecting the flag to make some difference. It makes none, and she files a bug.

This is the defined behavior. The setting relies on Linked billing, a beta feature of Claude Platform OAuth, where the `billing_policy` field marks who pays for a Claude API request. The token counting endpoint, `/v1/messages/count_tokens`, accepts that field when the request has the `user-profiles-billing-2026-10-01` beta header, but it ignores the field. Nothing in `billing_policy` affects the counting request.

The endpoints that can bill a customer are the Messages API (`/v1/messages`, except with billable code execution) and OpenAI SDK compatibility (`/v1/chat/completions`).